`mcp_authentication_failed_error` is the error type in Claude Managed Agents (beta) for failed authentication with a Model Context Protocol (MCP) server, and it appears in a `session.error` event. It has three causes. The server rejected the credential from the attached vault (a collection of registered credentials), the server required authentication when no matching credential was configured, or an OAuth token refresh failed.